**Q: To find the keys a teammate made, I filter on `principal_ids[]` with their user ID, right?**

That filter answers a different question. On the Claude API's List API Keys endpoint (`GET /v1/organizations/api_keys`), `principal_ids[]` matches the user or service account that a key acts as. It says nothing about who made the key.

To filter by creator, use the optional string query parameter `created_by_user_id` with the ID of the User who created the key:

```bash
curl "https://api.anthropic.com/v1/organizations/api_keys?created_by_user_id=user_01WxYzAbCdEfGhJkMnPqRsTu" \
    -H 'anthropic-version: 2026-10-21' \
    -H "Authorization: Bearer $ANTHROPIC_API_KEY"
```

In short, `created_by_user_id` selects by who created the key, and `principal_ids[]` selects by whom the key acts as.